A plugin in an internal marketplace is one of the options Claude Code offers for monorepos and large codebases. It can replace many per-directory CLAUDE.md files, the instruction files kept inside each package or subsystem, with one set of conventions that everyone installs. Like the other large-codebase settings, it is independent and is applied when it fits the repository.